**All permission-gated features greyed out for one Claude Enterprise member**

If a member of a Claude Enterprise organization finds every permission-gated feature greyed out or hidden, check their group membership. Custom roles reach people through groups, so someone with no group receives nothing from them. This happens when the member's role is set to "Custom" but they were never placed in a group. Adding them to one or more groups assigned to a custom role supplies the missing permissions.